A sales coordinator is setting up a workflow in Claude Cowork that depends on Salesforce, Slack, and a tool her company built itself. She dreads tracking down the link to each app separately and guessing whether she has missed one.

When the workflow comes as a plugin, those links can arrive with it. Connectors in a Claude Cowork plugin are the MCP integrations that the plugin depends on, and they are bundled so the user doesn't have to hunt for them. Examples include Salesforce, Asana, Slack, and internal tools, which covers both the commercial apps on her list and her company's own system.

A plugin is a single installable package built around a specific job. Connectors are one of its possible parts, along with skills (step-by-step playbooks) and subagents (purpose-built assistants).